# Worked example: a Claude Code gateway in Google Cloud's Agent Platform format

A platform team runs an LLM gateway and wants Claude Code to work through it. Claude Code requires at least one supported format from a gateway: Anthropic Messages, Amazon Bedrock InvokeModel, or Google Cloud's Agent Platform rawPredict. The team's upstream is Google Cloud's Claude endpoint, so it exposes rawPredict.

**Client setup.** The endpoint used to be named Vertex AI, and the environment variables still carry that spelling:

```bash
export CLAUDE_CODE_USE_VERTEX=1
export ANTHROPIC_VERTEX_BASE_URL=https://gateway.example.com
```

**Routing.** Claude Code calls the methods `:rawPredict` and `:streamRawPredict`. These are suffixes appended to the publisher model path, so a streaming request looks like this:

```text
/projects/{project}/locations/{location}/publishers/anthropic/models/{model}:streamRawPredict
```

The team writes its rules against the request path and not the entire URL. The same habit would be needed if it later added the Anthropic Messages format, where inference requests go to `/v1/messages?beta=true` with a query string attached.

**Forwarding.** This format has values to preserve in two places. The gateway passes along the `anthropic-beta` and `anthropic-version` request headers unchanged, and it also leaves the `anthropic_version` field in the request body as it was sent.

**Token counting.** The team decides to skip `count-tokens:rawPredict` for now. The endpoint is optional, and without it Claude Code bases its context-usage estimate on character counts.